Managing Spotify advertising through conversation is split across several named parts in one Claude marketplace plugin. Businesses and ad accounts go to account-admin, ad sets and ads go to ads, creative files go to assets, and audience work goes to audiences. Full campaigns described in plain text are handled by build-campaign, and there is a skill called Spotify Ads API Reference. An agent, spotify-ads-request-builder, and a PreToolUse entry that runs before a tool call also appear. These are the components listed for the Spotify Ads API plugin.